A developer inherits a PHP quiz generator that calls Claude to write practice questions for a driving school. His manager asks which version of the Claude API the app uses and how to move to a newer one. He searches the project for a version setting and finds none.

Every request to the Claude API does use an API version. With the Anthropic PHP SDK, that version is tied to the SDK itself: requests use the API version that was current when the installed SDK's major version was released. The answer to the manager's first question therefore depends on which major version of `anthropic-ai/sdk` the project has installed.

The second question has an equally direct answer. To move to a new API version, he upgrades the PHP SDK to a new major version. For example, version 1.0.0 is the first to use API version `2026-10-21`.